**Q: Am I right that triage tends to be the first thing teams hand over to Claude Tag?**

Yes. Anthropic's "The Claude Tag guide for startups" says triage is usually the first task teams hand to Claude in Slack. It describes triage channels as notoriously noisy, with constant interruptions from Sentry errors, Datadog alerts, customer bug reports and support requests that make it hard to find the signal. With Claude in the channel as a first responder, the guide says, the first pass is often done before the on-call engineer opens their laptop.